A conference app summarizes speakers' slide decks, exported as PDFs. One deck has eighty slides with barely a headline on each, and the developer is surprised that `usage.input_tokens` in the Claude API response is far higher than so few words would suggest.

Words are only one part of the count. With Claude's PDF support, a file's tokens depend on two quantities: the total text extracted and the number of pages. Every page is converted to an image, so it costs image tokens on top of its text tokens. A sparse slide still brings a page image along.

For planning, a page typically uses 1,500–3,000 text tokens depending on content density, and its image takes at most 1,568 visual tokens on every model. Token counting gives an estimate for a particular deck.